**The Failed (`control_failed`) attestation value**

`control_failed` is the Security posture attestation value Failed. The Claude Compliance API security posture response never shows such an attestation, so `attestation` is `null`. While it is in effect, the results are as follows:

| Control | `status` | `rating` |
| --- | --- | --- |
| Manual | `failed` | `failed` |
| Automatic, check passed | `failed` | `failed` |
| Automatic, check failed | The status that the check gives | `failed` |

On an automatic control with a failing check, the attestation leaves the check's status as it is.